A university immunologist wants a trial plan for a tumor treatment that works through the immune system. Her request does not say how far along development is or what the treatment will be tested against.

The Clinical Trial Initialization Skill, in the clinical-trial-protocol skill of Anthropic's anthropics/healthcare repository, offers example questions for both gaps. For a drug with unclear phase, such as a "cancer immunotherapy", they ask which phase is planned (Phase 1/2/3), whether the trial is first-in-human or prior safety data exist, and what the target cancer type and line of therapy are. For an unclear comparator, meaning what the intervention is measured against, they ask whether it is placebo, standard of care or active control, and whether existing treatments should be considered as comparators.

Claude is told to keep to a maximum of 3-5 questions. Her answers go into the `phase` and `comparator` fields under `discovery_clarifications` in `waypoints/intervention_metadata.json`.